**From someone writing the change ticket:** What should I tell stakeholders about availability while we redeploy the previous self-hosted Claude Managed Agents release, and what goes down first?

**Answer:** Announce an outage, because a redeploy of the old release is planned as one. The opening sequence is the same on Kubernetes and Docker Compose. Stop your clients first. Let running sessions finish if they can. Then stop any workers that you started yourself. The platform-specific steps that replace the new release with the old one follow. If the release that you're returning to is 0.16.x or earlier, this is also the moment to copy the session files that you need, since sessions can lose them when it starts.